`tunnel_token_revoked` is an activity type in Anthropic's Compliance API activity feed, which is listed with `GET /v1/compliance/activities`. An activity of this type records that an access token for MCP (Model Context Protocol) tunnels was revoked. Its `token_id` field is a required string. The `token_name` field is optional and can be null; when present, it holds the name that the administrator gave the token at creation, if the token was given one. The schema object for this activity is named `TunnelTokenRevoked`.